**Model list** and **Credential kind** are two fields on the Enterprise Admin Console's **Connection** page that Claude Code follows for signed-in developers. With **Model list**, developers can pick only the models on the list. With **Credential kind**, if Claude Desktop signs users in to Google Cloud or Microsoft Foundry, Claude Code requires the same sign-in in place of the developer's own cloud credentials. That requirement depends on the Claude Code version and on the organization's sign-in flow.